**Q: So a study about verifying AI output let an LLM label its own data and just trusted it? That seems ironic.**

The LLM's labels were not accepted unchecked. In Anthropic's September 2026 report "How people check Claude's work", an LLM first coded the interviews with Claude Academy participants into themes. A human evaluator then reviewed at least 10% of every theme, looking for coding inconsistencies. That review led to edits of the coding rubric, the set of criteria used to assign themes. Every dimension affected by the edits was re-coded in full against the revised rubric. Finally, a human again reviewed and analyzed all of the newly coded data sets. The 10% figure is a minimum for each theme in the first review.